Niklas Gustavsson of Spotify recalled a prediction that Boris Cherny, Creator of Claude Code, made to him around the September before their Office Hours interview: that nobody would be using an IDE (integrated development environment) by the end of the year. Gustavsson kept quiet but thought it was crazy, imagining a timeframe of maybe two years. Two months later he found himself no longer using an IDE. He described it as a change he had not seen in 30 years of this type of work.